To stop Anthropic from decrypting Claude Platform data while keeping a way back, you disable or revoke your key, and later you can re-enable it or restore Anthropic's access. Deletion offers no such path, as it is irreversible. Anthropic advises understanding this ahead of the permanent step of attaching the key to a workspace, along with the key's coverage and the list of features it switches off. The key in question is the customer-managed key (CMEK) that you hold in AWS KMS, Google Cloud KMS or Azure Key Vault.